**If I have to discard some of Claude's thinking blocks from a long history, which ones can go?**

Drop from the front or the back, never the middle. With preserved thinking on the Claude API, each block's `signature` records the previous thinking block, and a chain check verifies that sequence. The blocks you replay must form a contiguous window of the original. From blocks 1 to 5, sending 3, 4, 5 is contiguous, while 1, 2, 5 is not.

Removing a middle block or re-ordering blocks, with the rest of the prefix intact, reports kind `predecessor_missing` or `predecessor_reordered`. The diagnosis header reads `kind=predecessor_missing; pattern=not_applicable`. Make any forced strip deterministic and record it, so that later requests replay it identically.